A 400 validation error (`invalid_request_error`) from the Claude API points to a parameter that failed validation. Two of its causes are a `max_tokens` value that exceeds the model's limit and a tool definition whose schema is invalid. These errors are not retryable as sent, so the `max_tokens` value or the tool schema has to be corrected first.